**Preparing a Google Cloud project to serve Claude through a Claude apps gateway**

Claude models on Google Cloud's Agent Platform are published to particular regions, which the model card lists, and they have to be enabled for your project in Model Garden. The project also needs the platform's API, `aiplatform.googleapis.com`, turned on. The last piece is permission for the service account of the Claude apps gateway, whose `vertex` upstream in `gateway.yaml` sends the model requests. Give that account either a custom role with the `aiplatform.endpoints.predict` permission or the role `roles/aiplatform.user` on the project.